**Which region the 5.6 models use on Google Cloud's Agent Platform**

The region already set for the 5.5 models was reused for Opus 5.6 and Sonnet 5.6 on Google Cloud's Agent Platform, starting with Claude Code 2.1.354 on December 21, 2026. Where that region does not have the 5.6 models, 5.5 remains in use. This reuse of the 5.5 region applies unless one of two environment variables is set: `VERTEX_REGION_CLAUDE_5_6_OPUS` or `VERTEX_REGION_CLAUDE_5_6_SONNET`.